Leaving the marked block untouched is no guarantee that a Claude Messages API request will match its earlier cache entry. With the marker on block 9, correcting a typo in block 3 changes what the system computes at block 9, and so does editing block 9 itself. The reason is that Claude prompt caching hashes all content up to and including the `cache_control` block together. This value is the cumulative prefix hash, and it is what a breakpoint stores as its entry.